**Odd one: we call a Claude model on `bedrock-runtime` every day, yet AWS's allowed-modes request acts as if it doesn't exist. Should we drop it from our ZDR plans?**

No, a "not found" result doesn't rule the model out for zero data retention (ZDR). The request that reports a model's effective mode and allowed modes exists only on Amazon Bedrock's `bedrock-mantle` endpoint. Amazon Bedrock might offer your model only on `bedrock-runtime`, which has no such request, so the check can't tell you either way.

You settle it later in the setup. After setting the account's retention mode to `none`, send the model a test request. An answer means the account can use it with ZDR. A `ValidationException` about the retention mode means you restore the earlier mode and contact your Anthropic account team.